**The optional `type` on `agent_toolset_20260401` entries**

`type` is an optional field on each entry of the `configs` array in `agent_toolset_20260401`, the Claude Managed Agents toolset. As of the August 19, 2026 change, it typed the entry, while `name` did the job of identifying it. Since `type` could be left out, a request that sent only `name`, `enabled`, and `permission_policy` went on working. The visible difference was in the typed SDKs, where `configs` entries became per-tool types.